**Q: Someone handed me 30 "find and fix the bug" tasks to audit before we use them to compare Claude API agent setups. What's the thing people usually miss?**

Check how much of the investigation each prompt gives away. For every case that asks the agent to diagnose or fix something, look for the relevant log line, the name of the failing test, or the file where the problem lives. When the prompt already contains one of these, the case measures whether the model can read a hint, not whether it can find one. Mark those cases and rewrite them so that the prompt holds what a user would plausibly report, leaving the agent to locate the evidence.